Sessions are the Claude Managed Agents mechanism for running an agent, and that includes agents managed as files. `ant apply` (`ant` CLI 1.30.0 or later) creates an agent from a file on the first run and updates it on a later run after the file is edited. In either case, the developer then starts a session for the agent to put it to work. The agent's ID, a value such as `agent_011CYm1BLqPXpQRk5khsSXrs`, appears in the apply output when the agent is created and is recorded in `claude-lock.json`, the lockfile that the command writes.